# Questions about the sandbox runtime's settings file for Claude Code

The sandbox runtime (`@anthropic-ai/sandbox-runtime`, launched as `srt claude`) isolates the whole Claude Code process. It is a beta research preview, so its configuration format may change.

**Where does the configuration live?**
In `~/.srt-settings.json`, or in another file that you name with `--settings`. Prepare it before launching, because the runtime's defaults deny network access and keep writes within a small set of built-in runtime paths.

**What happens for each state of the file?**

| Situation | Result |
| :- | :- |
| No `~/.srt-settings.json` and no `--settings` | Starts with network blocked and writes confined to built-in paths |
| `~/.srt-settings.json` is empty, unreadable, or invalid | Refuses to start |
| The `--settings` file is empty, unreadable, or invalid | Refuses to start |
| The `--settings` file does not exist | Refuses to start |

**Which paths are writable in the fallback case?**
Built-in runtime paths such as `/tmp/claude`, `~/.npm/_logs`, and `~/.claude/debug`.

**Claude Code launched without errors. Are my settings active?**
Not necessarily. An absent default file produces a normal start, so the launch alone proves nothing about whether your configuration was read.

**Once I grant writes with `allowWrite`, is anything left to configure?**
Yes. The paths you open still include other places from which Claude Code loads configuration. List those under `denyWrite`. If you leave them writable, a session inside the sandbox can save hooks, permission rules, or MCP servers that execute outside the sandbox the next time you start Claude Code.